"Held out" describes the test split of an eval hillclimb, the process of improving a Claude app round by round against an eval, and the set has to stay that way throughout. The session that proposes changes must not see held-out content. The rule also restricts custom results pages built beyond `report.html`: it limits what they may show, and nothing they display about a test case may feed into the next change.